**I'm new to the Grafana Cloud plugin for Claude and noticed something called grafana-cloud-mcp-tools in it. Am I right that this is the part that helps with getting connected and signing in?**

Yes, connection and authorization are part of what it does. The Claude marketplace listing for the Grafana Cloud plugin shows `grafana-cloud-mcp-tools` under "What's included" and describes it as being for connecting to the Grafana Cloud MCP server and using it effectively. That server is the hosted one the plugin offers for Grafana Cloud observability. Setup and OAuth authorization are among the topics it covers. Its scope also extends past the first connection: the listing names natural-language questions to Grafana Assistant and observability investigations as uses it includes.